The administrator of a company's GitHub repositories wants every pull request checked automatically, with comments placed beside the code. His current plan is a script that someone has to maintain and trigger.

Code Review suits this better. It integrates directly with the repository and posts its findings as inline PR comments, with no CLI step. The tool he was scripting, Claude Code's `claude ultrareview` subcommand, runs the research-preview ultrareview and is started from the command line, a script, or CI:

```bash
claude ultrareview 1234 --post
```

With `--post` (v2.1.227 or later, `github.com` pull requests only), that subcommand leaves one plain comment from the user's GitHub account, not inline comments. For automatic reviews on GitHub pull requests he should choose Code Review, and keep ultrareview for a deeper pass before merging a substantial change.